**How do repeated runs get folded into a hillclimb paired delta? Each case has three reps on each side.**

Reps (repeated runs of one case) are averaged inside each case first. For a `PairedDelta` in the hillclimb state schema (v2), take every case present in both the variant and the reference. Average the variant's reps for that case, average the reference's reps, and subtract the second from the first. That yields one delta per case, and the confidence interval is computed over those per-case deltas.

Suppose one case scores 7, 8 and 9 under variant `v1` and 6, 6 and 6 under the baseline. The means are 8 and 6, so the case contributes a single delta of 2. A case that appears in only one of the two variants contributes nothing.